`/memories` is the path under which Claude addresses files when using the Claude API's memory tool on Claude 4 and later models. It serves as a prefix. The handler, meaning the application code that runs Claude's memory requests, maps that prefix onto real storage. A per-user directory is one possible target, and keys in a database are another, so a path such as `/memories/refund_policies.xml` resolves to whatever location the handler assigns it.